**Joining a Zoom breakout room with or without an assignment**

Entry to a breakout room takes two forms in the Zoom Windows Meeting SDK, as the Zoom plugin's example in Anthropic's knowledge-work-plugins repository lays out. Going into any room at all, with no assignment needed, is the capability of a minor role called Assistant, exposed as `IBOAssistant`. Going into the assigned room, and asking the admin for help, is what the Attendee role covers through `IBOAttendee`.